**Where do I get Claude for Outlook?**

Install it from the Microsoft Marketplace. That is the starting step for Claude for Outlook, the Claude add-in for your Outlook inbox and calendar. Before installing, check that your setup qualifies. The add-in is available on all paid plans, and your mailbox must be on Exchange Online whichever client you use. Supported clients are Outlook on the web, new and classic Outlook on Windows, and Outlook on Mac, and the Windows and Mac clients also need a Microsoft 365 subscription.